**Q: I thought chatting with Claude Tag was the only way to change its memory. Is there really no admin view?**

There is one, for Owners. Owners of your Claude organization can view, edit, and delete Claude Tag's memory notes in Claude Tag's admin settings on claude.ai. That covers both kinds: a channel's notes, which Claude uses in later threads in that channel only, and the workspace notes, which Claude can use in every channel. If you are not an Owner, the conversational route remains available, since anyone in the channel can ask Claude to add, correct, or remove a note. To see what is there first, ask `@Claude what do you remember about this channel?`.